`SessionCreateParams`, the request class for opening a Claude Managed Agents (beta) session in the Anthropic Java SDK, has to point at an agent that was created beforehand. For that reason the Java flow always opens with `client.beta().agents().create()`. Once the agent exists, the session refers to it in either of two ways: by ID, or with the typed `BetaManagedAgentsAgentParams` builder from `com.anthropic.models.beta.sessions`.

```java
// by ID
.agent(agent.id())
// typed form
BetaManagedAgentsAgentParams.builder()...build()
```

Both forms reference an existing agent, so neither removes the creation step.